Eligible does not mean unrestricted where zero data retention (ZDR) and unbuffered tool input meet on Claude Platform. For requests to `/v1/messages`, the ZDR status has a qualifier saying that Covered Models face restrictions. A developer checking ZDR terms has to account for whether the chosen model is a Covered Model before relying on this capability, whose name is fine-grained tool streaming.